Embedding dimension is the number of values in each vector an embedding model returns. For most Voyage AI by MongoDB embedding models the default is 1024, with 256, 512, and 2048 also supported. Four models depart from that pattern. `voyage-4-nano` defaults to 2048 and can also produce 256, 512, or 1024. `voyage-finance-2`, `voyage-law-2`, and `voyage-multimodal-3` offer 1024 only.